**Questions and Answers: LinkedIn Ads Skills by PaidSync.ai**

*What is it?*
It is a plugin listed in the Claude marketplace that supplies LinkedIn Ads skills for LinkedIn Campaign Manager. Its coverage runs across account auditing, finding wasted spend by job title, seniority and company, checking the Insight Tag and conversion tracking, reviewing and building Lead Gen Forms, building campaigns, and recapping results.

*What comes with it?*
There is one connector, Paidsync, whose endpoint is `mcp.paidsync.ai`. There are also six skills, named `linkedin-account-audit`, `linkedin-campaign-build`, `linkedin-conversion-tracking-check`, `linkedin-lead-gen-forms`, `linkedin-results-recap` and `linkedin-wasted-spend`.

*Is the live connector the only way to use the skills?*
No. The skills can work live through the bundled PaidSync connector, but they can also work from files the user exports from Campaign Manager.

*Will the skills alter an account on their own?*
The listing says the skills ask for the user's approval before any change.

*How does the plugin judge a Lead Gen Form?*
The `linkedin-lead-gen-forms` skill reviews and builds these forms with lead quality in view, not just the number of leads. It weighs cost per lead against cost per qualified lead, where the qualified figure comes from the CRM, the advertiser's customer relationship management system. It also considers how often forms are opened, the rate at which they are completed, and the fields and custom questions they contain.